**Worked example: revising and later archiving a Claude Managed Agents agent in Java**

A team runs a coding agent on Claude Managed Agents (beta), created through the Anthropic Java SDK with the model `claude-opus-5-6` and the system prompt "You are a helpful coding assistant." An agent is the stored, versioned configuration that sessions reference by ID. The variable `agent` holds it, and `client` is an initialized SDK client.

**Changing the prompt.** The team wants the instructions to call for tests. No second agent is needed, since `client.beta().agents().update(...)` handles the change. Its first argument is the agent ID. Its second is an `AgentUpdateParams`, from `com.anthropic.models.beta.agents`, stating the current version and the replacement system prompt.

```java
import com.anthropic.models.beta.agents.AgentUpdateParams;

var updatedAgent = client.beta().agents().update(agent.id(), AgentUpdateParams.builder()
    .version(agent.version())
    .system("You are a helpful coding agent. Always write tests.")
    .build());
```

**Reading the result.** The call hands back the agent as updated. Because versions are immutable, the edit produced a fresh version, which the team reads from the returned object and not from the older `agent` variable.

```java
System.out.println("New version: " + updatedAgent.version());
```

**Archiving.** When the project ends, the team archives the agent, a call that is given just the ID.

```java
var archived = client.beta().agents().archive(agent.id());
System.out.println("Archived at: " + archived.archivedAt().orElseThrow());
```

The two return values are read differently. `updatedAgent.version()` is printed directly, whereas `archived.archivedAt()` is an Optional, so the example calls `orElseThrow()` to get the value inside it.